**I'm new to the Claude API. What is a "Developer API key," and is it the same as the admin key my manager mentioned?**

They are two different things. A Developer API key is a secret that you create in the Claude Console and send with every request in order to call Claude. An Admin API key has another job, which is managing an organization.

A Developer API key is a good fit in two situations: when a tool requires a key, and when your code runs on a server that has no identity provider available. Outside those cases you might not need one at all, because Claude Platform also offers authentication methods that use no key.